**I think Claude's safety filtering got my request wrong, and the explanation I saw confused me. Is it even worth telling anyone?**

Yes, Anthropic asks for exactly this. It encourages Claude users to send feedback by email, and it wants to hear about two things: the safety measures themselves, and the way those measures are explained to users. The measures include detection models that flag potentially harmful content and filters that may block a response. Anthropic acknowledges that they can be wrong through false positives or false negatives, and it says user feedback plays a key role in improving these safety systems. Both of your complaints fall within what it invites.